Many short written steps are better than one long unwritten one, according to `/math-proof:solo`, the single-session skill in Anthropic's math-proof plugin. In practice this means a fixed order for each message. The plan and the exact statement under attack go into `DIR/notes.md` (DIR being the run directory) near the start, ahead of any lengthy derivation, and each concrete intermediate result is added to that file the moment it is reached.